**On-call question: what does a 400 mean when the message finishes with ``but no `web_fetch` tool was provided``?**

Your request is resuming a turn in which a server tool is still waiting, and the request no longer defines that tool. On the Claude API, when Claude calls a server tool such as `web_fetch` together with a client tool that your code runs, the API defers the server call until you return the client `tool_result` blocks. If `web_fetch` is missing from `tools` in that follow-up, the request fails with this error.

To fix it, send the same `tools` array as the original request. Compare the two request bodies, and look for code that lists only your client tools when posting results.